**`toJSON()` and `toolResult()` on a computer toolset driver**

`desktop.toJSON()` and `desktop.toolResult(toolUse)` let an Anthropic TypeScript SDK computer toolset driver (a `BetaAbstractComputerToolset20260801` subclass instance, here `desktop`) work without the tool runner. Put `desktop.toJSON()` in the `tools` of `client.beta.messages.create()`. In the reply, a computer `tool_use` block is one whose `toolset_name` equals `desktop.toolsetName`, and `desktop.toolResult()` answers it. A refusal or failure is returned as an `is_error` result, and after one your loop must not run the turn's later computer actions.

```ts
const content = 'Not executed: an earlier computer action in this turn failed.';
const results: Anthropic.Beta.BetaToolResultBlockParam[] = [];
for (const use of message.content) {
  if (use.type !== 'tool_use' || use.toolset_name !== desktop.toolsetName) continue;
  const { id: tool_use_id, toolset_name } = use;
  if (!results[results.length - 1]?.is_error) results.push(await desktop.toolResult(use));
  else results.push({ type: 'tool_result', tool_use_id, toolset_name, is_error: true, content });
}
```